**Two forms of the unverified-policy message in Remote Control**

`/remote-control` and `claude remote-control` print `Couldn't verify your organization's policy for remote control.` plus what to do next when Claude Code can't confirm that your organization allows Remote Control, its phone and browser access to a local session. Auto-connect at session start uses different wording: `couldn't verify your organization's policy — check your network connection and try again`. That text is prefixed with `Remote Control failed` in the notification and `Remote Control disconnected` in the conversation, and the session then leaves Remote Control off.